**Q: The Claude API disabled my telemetry destination automatically. I think I can just re-enable it with an update instead of deleting and recreating it. True? And what happens if I set it to disabled again while it's already off?**

True. Every automatic disable is reversible with an update that sets `state` to `enabled`, sent to `POST /v1/organizations/telemetry_destinations/{destination_id}`. That covers all three automatic reasons: `sustained_failure`, `invalid_address` and `redirect`.

As for your second question, an update that sets `disabled` on a destination that is already disabled keeps its existing reason. A destination disabled for `sustained_failure`, for example, still shows `sustained_failure` after such an update.